A technical program manager at a game studio has to run a meeting on Tuesday about last week's login outage. He needs an accurate sequence of events, evidence of how players were affected, good questions for the room, and a starting list of follow-up work.

The retrospective skill in the Rootly plugin for Claude prepares a Rootly post-incident review, the look back that a team holds after an incident. The review it prepares contains sourced metadata, a timeline, impact evidence, facilitation questions, and action proposals. Those parts line up with his needs: the timeline gives the sequence, the facilitation questions help him lead the discussion, and the action proposals give the team something to consider. The skill is meant for retrospectives and for incident action-item reviews, and the `/action` slash command is an alias for it.